Two comparator bugs shipped in the referee of Run 1 of the Claude Code Migration Kit before that referee could be trusted. Runs 1 through 3 had all waited until Step 6 to build their judge, the harness that compares old code with the port. Preventing this late-judge failure is why the kit includes `prompts/00b-judge-setup.md`, which builds the judge before Step 1. The kit labels that prompt as designed but not yet dogfooded, so what it produces should be debugged as a draft and not accepted as a verdict.